An IT administrator at an architecture firm is asked to get Claude's server-side timing data into the firm's monitoring tool. A colleague sends her the private IP address of an internal server, with `/v1/traces` on the end.

The feature is a telemetry destination, the endpoint to which the Claude API sends its own OpenTelemetry spans (beta, Claude API only). Only organization admins can add one. In the Claude Console she opens Settings > Telemetry destinations, chooses Add destination, and picks her provider or Custom.

The colleague's address won't work. The OTLP endpoint URL must be the HTTPS base URL of the backend's OTLP/HTTP endpoint: port 443, a hostname instead of an IP, no redirects, and no `/v1/traces` appended. The API delivers only to public HTTPS hosts, so that a destination can't point at internal infrastructure. She needs her backend's public hostname.